If the organization can access a Claude model, looking up that model's rate limits finds its group, the entry holding the limits that it counts against. A lookup that ends in a 404 error therefore says that the string sent belongs to no rate limit group at all. This behavior comes from the `model` filter of the Rate Limits API organization endpoint, part of the Admin API, which the Anthropic Python SDK exposes like this:

```python
client = anthropic.Anthropic()

for entry in client.organization.rate_limits.list(model="claude-opus-5-6"):
    print(entry.group.type)
```